A strategy manager at a mid-sized manufacturer is reviewing the Market Researcher agent plugin in Anthropic's GitHub repository anthropics/financial-services. She has read the main instruction file of its competitive-analysis skill, SKILL.md, and cannot find how a list of acquisitions or a set of upside and downside cases should be laid out.

Those layouts live in a separate reference file, references/schemas.md. It describes itself as holding "Additional table formats not shown in main SKILL.md." The file contains three templates: an M&A transaction table for recording deals, a scenario analysis table with Bull, Base and Bear cases, and a slide structure. She can open it at this path in the repository:

```
plugins/agent-plugins/market-researcher/skills/competitive-analysis/references/schemas.md
```

The repository states that its agents draft analyst work product for review by a qualified professional.